**Code review: a model allowlist for programmatic tool calling**

This pull request adds a Python guard that runs before the application enables programmatic tool calling, the feature in which Claude writes code that calls your tools inside a code execution container. The labels are the application's own display names.

```python
SUPPORTED = {
    "Fable 5.2", "Fable 5.1", "Fable 5",
    "Mythos 5.2", "Mythos 5.1", "Mythos 5", "Mythos Preview",
    "Opus 5.6", "Opus 5.5", "Opus 5",
    "Opus 4.8", "Opus 4.7", "Opus 4.6", "Opus 4.5",
    "Sonnet 5.6", "Sonnet 5.5", "Sonnet 5", "Sonnet 4.6",
    "Haiku 5.5",
}

def can_use(platform, model):
    return model in SUPPORTED
```

**Blocking: `platform` is ignored.** Four platforms offer the feature through the Messages API: the Claude API, Claude Platform on AWS, Claude Models on Google Cloud (Anthropic managed), and Microsoft Foundry (hosted on Anthropic). Their model lists are not identical, and this set matches only the Claude API.

**Wrong on AWS.** Claude Platform on AWS lists Claude Fable 5.2, 5.1 and 5; Opus 5.6, 5.5, 5, 4.8, 4.7, 4.6 and 4.5; Sonnet 5.6, 5.5, 5 and 4.6; and Haiku 5.5. It lists no Mythos model, so the guard approves four models that it should refuse. Claude Mythos 5.2, 5.1 and 5 are supported on the other three platforms.

**Wrong on Google Cloud and Foundry.** Claude Mythos Preview is listed for the Claude API alone.

Suggested fix:

```python
MYTHOS_5X = {"Mythos 5.2", "Mythos 5.1", "Mythos 5"}

BY_PLATFORM = {
    "claude_api": SUPPORTED,
    "google_cloud": SUPPORTED - {"Mythos Preview"},
    "foundry": SUPPORTED - {"Mythos Preview"},
    "aws": SUPPORTED - {"Mythos Preview"} - MYTHOS_5X,
}

def can_use(platform, model):
    return model in BY_PLATFORM.get(platform, set())
```

The revised guard also returns `False` for any platform outside the four.